`inference_geo` in a Claude Managed Agents model configuration pins the geography that serves model requests for sessions running that agent. When the pinned value is `"us"`, those model requests are priced at 1.1x the standard rate. This is the same multiplier that applies to US-only inference on Claude 4.6 and later models through the Messages API.